**`list_releases` vs `get_release` in TestDino: when does Claude use which?**

It depends on whether you are still searching or already know the release. The `testdino-releases` skill in the TestDino plugin tells Claude to use `list_releases` when the user needs discovery, filtering, or release lookup. It points Claude to `get_release` in two situations: when the user already has a specific `releaseId`, which is the identifier of one release, or when the user needs full release details. Asking to list the releases in a project is therefore a job for `list_releases`, while asking to show details for release MS-12 fits `get_release`.